When an incident occurs, engineers need logs, error reports and system metrics gathered in one place. The financial operations company Ramp was building tooling to have that aggregation done autonomously, Anthropic's customer story reported, drawing on its observability stack, which includes Datadog and Sentry. The link runs through Model Context Protocol (MCP) servers, and the agent that collects the data is Claude Code.